`RequestOptions::with()` in the Anthropic PHP SDK has three options for undocumented parameters: `extraQueryParams`, `extraBodyParams` and `extraHeaders`. Each is an associative array, keys are written as the API spells them (such as `max_tokens`), and the result goes in the `requestOptions:` argument of a call to any endpoint. Undocumented response properties can be read as well.

```php
use Anthropic\RequestOptions;

$message = $client->messages->create(
    maxTokens: 1024,
    messages: [['role' => 'user', 'content' => 'Hello, Claude']],
    model: 'claude-opus-5-6',
    requestOptions: RequestOptions::with(
        extraQueryParams: ['my_query_parameter' => 'value'],
        extraBodyParams: ['my_body_parameter' => 'value'],
        extraHeaders: ['my-header' => 'value'],
    ),
);
```